**Worked example: two tasks with the Wealthbox plugin for Claude**

Consider a hypothetical advisor who keeps clients and prospects in Wealthbox CRM and has added the Wealthbox plugin from the Claude marketplace on claude.com. The plugin offers advisor workflows, packaged as named skills, in five areas: preparing for client meetings, tracking client service requests, orchestrating onboarding data, keeping recommendation and suitability records, and identifying the clients whom an external change affects. Two tasks arrive on the same day.

*Task one: news of an external change.* The advisor learns of a change and does not yet know whom it touches. The matching skill is `identify-clients-affected-by-change`. Per the plugin's listing, the skill reads the change and works out which clients or prospects in Wealthbox are likely to be affected. It also determines what follow-up should occur, so the advisor receives both the likely affected people and the follow-up.

*Task two: a request from a client.* Later, one client sends a request. The person is already known here, and the need is to organize the response. The advisor turns to `manage-client-service-request`, which converts the request into a Wealthbox service process that is tracked and has multiple steps. That process is informed by the complete client relationship.

The two tasks begin at different points. The first starts from an outside event and narrows to the clients or prospects likely to be affected, while the second starts from one client's request and expands it into a tracked series of steps.